**Upgrading `ant` to 2.0.0: will it reject my old `--type` flag?**

*I assumed a major version drops redundant flags, so I'm about to strip `--type file` out of a dozen shell scripts that call `ant beta:sessions:resources add`.*

You can skip that cleanup. Version 2 of the `ant` CLI, which uses Claude API version `2026-10-21`, still accepts `--type file` on `ant beta:sessions:resources add`, and those commands run as they did. The flag went from something you supply to something optional. On that command `file` is the only value `--type` can hold, so v2 sends it when you leave the flag off. New scripts can omit it, and old scripts can keep it.